"The legacy system is the truth" is a configuration in Claude Academy's AI-native SDLC playbook in which Jira, ServiceNow or the requirements tool holds the authoritative record. The Markdown artifacts are working copies. Claude reads the record at the start of the session, then writes the outcome back through a Model Context Protocol (MCP) connector in the same session that produced the spec or the plan.